**How does `cma-dispatcher` preflight judge my StorageClass? Mine uses `Retain`.**

`Retain` draws a warning, not a failure. On the claim path (`-claim-mode sandbox_claim`), the `cma-dispatcher` preflight checks that each volume claim template's StorageClass, or the cluster default, exists.

On the direct path (`-claim-mode direct`), the check looks at how a CMA session's `/workspace` is backed. If the template defines no `workspace` volume and a workspace claim size is configured (`-workspace-claim-size`), the claim's StorageClass or the cluster default must exist, and `Retain` is again a warning. With no template `workspace` volume and no claim size, preflight warns that an emptyDir backs `/workspace` and that a suspend discards it.